**How do I stop Mac users from installing their own configuration profiles next to our managed Claude Desktop profile?**

Set Apple's `allowUIConfigurationProfileInstallation` restriction to `false`, which leaves profile installation to your MDM on the Macs running managed Claude Desktop. Two conditions are worth planning for. The restriction applies on macOS 13 and later, so check which macOS versions your fleet runs. It also has a side effect beyond profiles: users can no longer install certificates themselves. If people in your organization currently add certificates on their own, account for that before you turn the restriction on.